A researcher studying library catalogues is adapting the Text-to-SQL cookbook from Anthropic's claude-cookbooks repository to his own database. He has two questions: can he write his own kind of check for a generated query, and is he limited to a CSV file for the results?

The cookbook's evaluation README says that Promptfoo, the tool that runs its tests, offers various built-in test types and also lets users define their own. For details on the built-in types it refers readers to the Promptfoo docs, at https://www.promptfoo.dev/docs/getting-started. The README also says that Promptfoo supports various output formats; the cookbook's own command writes to `../data/results.csv`. In `promptfooconfig.yaml`, test cases go in the Tests section, and the Output section specifies the format and location of results.